**Self-check: five cases for the Claude Files API (Python SDK)**

The Files API stores files so that Messages API requests can refer to them by ID. Decide each case before reading its answer.

**1. A developer wants to upload a 620 MB scanned archive.**
The file is too large. The maximum is 500 MB per file, under an overall allowance of 1 TB of storage per organization.

**2. A script calls `client.files.upload(file=Path("notes.pdf"), expires_in_seconds=600)`.**
Ten minutes falls below the allowed range. `expires_in_seconds` takes a whole number from 3,600 (1 hour) up to 7,776,000 (90 days), and the clock starts at upload.

**3. A file was given a seven-day expiry, and the project now runs for a month.**
The expiry of that file is fixed and cannot be extended afterward. Once the seven days pass, any Messages API request that references it fails. Expiry is also no guarantee of deletion; the File expiration topic in the Files documentation should be read before expiry is relied on for data handling.

**4. An application reaches Claude through Google Vertex AI and plans to reference uploads by `file_id`.**
That plan does not work, since the Files API is unavailable on Google Vertex AI. The same holds for Amazon Bedrock.

**5. A service built on `AsyncAnthropic`, the SDK's asynchronous client, must choose a value for `file`.**
The argument comes in three forms: a `(filename, content, content_type)` tuple, an open binary file object, or a `pathlib.Path` (any `PathLike` qualifies). The path suits this service, because the SDK reads it for the caller and doing so is async-safe with `AsyncAnthropic`.